Suppose a team wants to run the same fact-checking job again later. What carries over depends on the Claude Agent SDK approach. Reusing only the prompt is what one agent working alone offers. Reusing the definitions of the workers is what subagents offer. Repeating the whole orchestration calls for a dynamic workflow, since its plan is a JavaScript script that can be saved and re-run. From Python, that option takes `claude-agent-sdk` 0.2.90 or later.